**Moving a long-form writing tool from AWS over to Microsoft Foundry hosted on Azure. Will our model choice for resuming paused turns narrow?**

It will have fewer entries. Microsoft Foundry (hosted on Azure) lists seven models for the Resumable Messages beta, against ten on Amazon Bedrock and eleven each on Amazon Bedrock (bedrock-runtime) and Claude Platform on AWS. That makes it the shortest list of the four.

The seven are Claude Opus 5.5, Claude Opus 5, Claude Opus 4.8, Claude Sonnet 5.6, Claude Sonnet 5.5, Claude Sonnet 5 and Claude Haiku 5.5. If your tool relies on a Claude Fable or Claude Mythos model to pause a response and continue it with a resumption token, you need one of these seven instead. Microsoft Foundry (hosted on Anthropic) has its own, longer list.